Dmitri, a data engineer at a retailer, is loading agent session activity into a warehouse table. He wants one type that covers every record he might receive, plus a column that says what kind of record each one is.

The beta Claude Managed Agents API gives him two matching types. `BetaManagedAgentsSessionEvent` is the union type for all event types in a session; its members include `BetaManagedAgentsUserMessageEvent`, `BetaManagedAgentsUserInterruptEvent` and `BetaManagedAgentsUserToolConfirmationEvent`. `BetaManagedAgentsSessionEventType` is the `type` of a session event, a string whose values include:

```
"user.message"
"user.interrupt"
"user.tool_confirmation"
```

Those three are only part of a much longer list of values. Dmitri models each incoming row as a `BetaManagedAgentsSessionEvent` and stores its `type` string in the kind column, so he can filter later for, say, every `"user.interrupt"`.